A technical writer notices something odd in the Claude Code terminal. The keyword that asks for extra effort on one turn appeared in bright colors in yesterday's prompt, but today it looks like ordinary text, and he wonders whether it still does anything.

The coloring is a signal. The word ultrathink, which can raise a turn to xhigh effort, shows in rainbow colors only where it is able to raise effort. It does not get the colors when it is quoted, when it is part of a file path, or when a lower effort limit holds it back. His prompt today had the word inside quotation marks, because he was asking about a sentence in his draft, which explains the plain text. If an unquoted ultrathink outside any file path still lacks the colors, a lower effort limit is one thing to check.